How much context can a Claude model hold when it is called through a Google Cloud project on the Anthropic-run offering? Exactly as much as the same model holds on the Claude API. Claude Models on Google Cloud (Anthropic managed) keeps each model's context window size unchanged, so a developer sizing prompts should look up the per-model limit on the Context windows page and use that figure.